**Questions and answers: what does a zero mean in a Claude app eval?**

*Why can't I trust the score column alone?*
Failures with different causes look identical there. An eval runner for a Claude-powered app loads inputs, runs the app on each, grades the outputs, writes per-case results to disk and prints a summary line with the headline score and a confidence interval. The interval helps separate signal from noise, but it does not say why a given attempt failed. For that, every failed attempt carries a failure class.

*Which classes are there?*
There are four: refusal, harness-or-serving error, timeout and genuine failure. Each needs different handling.

*Where is the class stored?*
For an outcome that was graded, such as a refusal, it goes in `grade` or in the row's `meta` within `results.jsonl`. Harness failures can go in a separate errors sidecar, `errors.jsonl`.

*Can a harness failure simply be written to `results.jsonl` with a label?*
No. Rows there are keyed by `(case, rep)`, one test case and one repetition of it, and resume skips keys that already have a row. A harness failure occupying that slot would never be re-run.

*The same `(case, rep)` appears three times in my sidecar. Is that a bug?*
It is expected. The sidecar is append-only across resumes and gains one line per failed attempt. Once that key succeeds and lands in `results.jsonl`, the success supersedes the error lines.

*Does a case that ran out of time score zero?*
It does not. When the per-case wall-clock ceiling fires, the case is failed and recorded as a timeout. The runner gets its slot back and stops retrying, although the request itself cannot be aborted by the ceiling and may still be running.